Schools subscribe to a language-tutoring platform whose lessons come from Claude Models on Google Cloud (Anthropic managed). The developer wants to register each school so that requests are attributed to it, and starts hunting for an API key to paste into the registration job.

The feature is user profiles, one per end customer, and on this platform an API key is the wrong credential. The job authenticates with Google Cloud credentials and creates the profiles in the company's own organization on Claude Models on Google Cloud (Anthropic managed). It can go through the latest version of that platform's SDK client, or call the organization-level base URL. Profiles created in this organization need no prior link. If another organization created them, the developer should check the guidance on requests that return a `400`.